Someone at a car-sharing company reworded the code reviewer's prompt on Friday, and by Monday two engineers disagree about whether it helped. One remembers more comments, the other remembers more noise, and neither has numbers.

Prompt changes for a Claude Sonnet 5 code-review harness should be validated by iterating against a subset of your evals or test cases and checking for gains in recall or F1 score. Recall is the share of real bugs that the reviewer reports. F1 combines recall with precision, the share of reports that are real, so it speaks to both engineers' impressions.

The company can pull a subset of its test cases with known bugs, run the old and new prompts on Claude Sonnet 5, and compare scores, repeating after each edit. Measurement matters here because conservative wording typically raises precision on Claude Sonnet 5 while measured recall can fall.